**Choosing the permission mode that follows an auto-approved plan**

By default, a hook that approves `ExitPlanMode` in Claude Code returns the session to the permission mode it had before plan mode. To land in a chosen mode instead, such as `acceptEdits` in a terminal session, extend the decision that the `PermissionRequest` hook builds with `jq`:

```
decision: {behavior: "allow", updatedInput: .tool_input, updatedPermissions: [{type: "setMode", mode: "acceptEdits", destination: "session"}]}
```

The value `"session"` for `destination` keeps the change out of settings files while still applying it. The object that performs the switch is the `setMode` entry inside `updatedPermissions`.